# Worked Example: A Short-Lived Zoom SDK Token and the Responses That Follow

This example applies three entries from "Known Limitations & Quirks", a reference file in the partner-built Zoom plugin in Anthropic's knowledge-work-plugins repository. A developer is building an app that signs users into the Zoom Meeting SDK and creates meetings through Zoom's API.

**The signature.** An SDK signature token carries an issue time, `iat`, and an expiry time, `exp`. The developer wants a token that expires quickly, but the reference says Zoom may require `exp - iat >= 2 hours`. Its workaround moves `iat` into the past:

```javascript
const iat = Math.floor(Date.now() / 1000) - 7200; // 2 hours ago
const exp = Math.floor(Date.now() / 1000) + 10;   // 10 seconds from now
```

The gap between the two values is about 7200 + 10 = 7210 seconds, slightly over two hours, so the validity check is met. The token itself expires 10 seconds after it is generated.

**The SDK result.** A Meeting SDK call then returns 0, and the developer's first draft logs this as a failure. That reading is wrong. The reference warns that 0 often means success in Zoom SDKs, and in its Meeting SDK example `SDKERR_SUCCESS = 0` is success while `SDKERR_UNKNOWN = 1` is an error. The developer rewrites the check against the enum values.

**The API result.** Creating many meetings in a row produces a 429 error. The reference classes the create and update meeting endpoints as "Heavy", with stricter rate limits. Following its advice, the developer adds exponential backoff for 429 responses, lengthening the wait before each retry, and reads the response headers to see how much quota remains.